**Why an unused skill takes little context in Claude Code**

A long playbook does not have to sit in Claude's context all session. If it is written as a skill in Claude Code, only its name and description are present in each request under the default behavior, starting from the beginning of the session. The body arrives later, either because the user typed `/<name>` or because Claude loaded it automatically. This applies to model-invocable skills, meaning those Claude is allowed to load itself.